Deploying the right domain or ID doesn't finish the repair of a Claude Enterprise MCP tunnel install. Setup tokens requested for the correct tunnel may still be valid, and a second tunnel used by mistake may still hold the install's tokens or its certificate authority (CA). Clearing these is the last stage of the procedure, revoking the unused credentials. An Owner performs the revocations in claude.ai and leaves anything that the other tunnel's installs need. Research preview tunnels follow these instructions only from release 3.0.0 onward.